An executive assistant, Renée, is setting up her director's laptop so Claude can assemble a quarterly presentation from the company's tools. She wants a checklist before the director sits down.

For building a deck from connected tools with Claude Cowork, these are required:

- Claude Desktop, with access to local files.
- At least one connected source: Slack, Google Drive or email.
- Claude in Chrome, if the prompt asks Claude to check live dashboards.

One item is optional: the previous quarter's board deck, which helps with continuity and comparison. The director plans to have Claude verify revenue against a live dashboard, so Renée includes Claude in Chrome. She connects Google Drive, grants local file access in Claude Desktop, and adds last quarter's deck to the local files since she has it handy.